**I'm filing a ticket with networking so our MCP tunnel can use the forward proxy. What should I ask for?**

For a Claude Enterprise MCP tunnel, cover three things in the ticket:

1. **The proxy address.** The forward proxy has to allow the tunnel stack's connections to Anthropic.
2. **A path for other outbound traffic.** Only connections to Anthropic use the forward proxy, so image pulls and other outbound connections need a path of their own.
3. **The proxy's egress address.** If your organization has an IP allowlist, that address needs an entry on it. Without an allowlist, this item doesn't apply.